Sales of single bags of a house blend have not moved in months at Daniel's coffee roastery, and he is close to dropping it from his marketing. He also offers that blend on monthly delivery and has not looked at those numbers separately.

Looking at them could change his decision. The content-strategy skill in Anthropic's Small Business plugin uses Stripe for subscription and recurring revenue, where the business has any. The skill describes this as useful for spotting a product whose one-time sales are flat but whose recurring base is growing, a pattern that changes what to promote and how. If Daniel's subscriptions are billed through Stripe, the skill's sales brief can take that revenue into account alongside one-time purchases. A business with no recurring revenue has nothing of this kind for the skill to pull.